A freelance app developer has linked his whiteboard account to his coding assistant and is now staring at an empty prompt, unsure how to phrase a first request.

The marketplace listing for the Miro plugin for Claude Code suggests four prompts to try once a Miro workspace is connected:

```
Summarize the board [board URL]
Create a flowchart for the login flow
Extract specs from the board
Review PR 123 on the board
```

All four are plain sentences, because the plugin loads the right skill automatically from a natural-language description. They correspond to work the plugin's skills cover: summarizing a board (/miro-browse), creating diagrams (/miro-diagram), extracting board content into local spec files (/miro-code-spec), and turning a pull request into a visual code review (/miro-code-review). The developer shares his own board's URL in place of the bracketed text in the first example.